**How do I turn on Priority Tier for `claude-haiku-5-5`?**

You can't: Priority Tier is not supported on Claude Haiku 5.5. Changing the model ID or any other request setting won't bring it over from an older model.

This matters most to an organization that already holds a Priority Tier commitment on Claude Haiku 4.5. Such an organization has to plan capacity for Claude Haiku 5.5 separately, as its own task next to the code changes of the migration. When you size that traffic, use fresh token counts, because the same input text produces approximately 30 percent more tokens on Claude Haiku 5.5 than on Claude Haiku 4.5, with the exact increase depending on the content.